**A leftover login gives a script the account's powers**

Suppose a browser profile is still logged in to a site when an agent starts working. Script executed on that site's page acts with the session, and it has the page's cookies and storage as well. For this reason, a profile used with Claude's browser toolset (beta, Python and TypeScript SDKs) must be signed out of every account whose data or actions you would withhold from Claude. The toolset member that runs script with this page-level authority is `javascript_exec`.